A real-estate research tool has three specialist agents available for bulk jobs. A developer sends an update naming only a fourth, a zoning analyst, and the original three vanish from the configuration. This follows from how Claude Managed Agents (beta) handles `agents.update()` on a `multiagent_20261001` block. Updates to an agent that already has this type are merged level by level, but lists are an exception: a `predefined_agents` list that is sent replaces the stored list. To add the zoning analyst to `workflows.predefined_agents`, the list of agents that dynamic workflow runs can use, the developer sends all four.

Clearing a value needs similar care. A key sent as `null` goes back to its default, and so does every key inside it. To leave a setting as it is, the developer omits the key, which keeps its stored value.